A Python script that shows both the reasoning summary and the reply from Claude Opus 5.6 has to cope with responses where thinking comes first and responses where it never appears. Looping over every block and branching on its kind handles both cases. In the Anthropic Python SDK the kind is `block.type`, the summary is `block.thinking`, and the reply is `block.text`. The request turns on summaries with `"display": "summarized"` under adaptive thinking.

```python
import anthropic

client = anthropic.Anthropic()

response = client.messages.create(
    model="claude-opus-5-6",
    max_tokens=16000,
    thinking={"type": "adaptive", "display": "summarized"},
    messages=[{"role": "user", "content": "Plan how to split a monolith into services."}],
)

for block in response.content:
    match block.type:
        case "thinking":
            print("[thinking]", block.thinking)
        case "text":
            print("[reply]", block.text)
```